**Amazon Bedrock is the exception for the older computer use tool**

Whether an existing computer use agent breaks on Claude Fable 5.2 depends on its platform. On Amazon Bedrock, the `computer_20251124` tool type doesn't trigger the error described here. Everywhere else, a `tools` entry of that type, which Claude Fable 5 accepts with its beta header, gets a 400 error from Claude Fable 5.2. Affected agents need their loop revised and a different declaration:

```text
computer_toolset_20260801
```